`Run` in the C# SDK and the tool's handler in the Go SDK are where an approval gate goes on the Claude API tool runner (beta). An approval gate is the check that decides whether a tool call may execute. In C#, make the check in `Run` and return a "user declined" result, because `runner.PushMessages(...)` doesn't stop the function. In Go, make it in the handler, because `AppendMessages` doesn't take over from the loop.